Markifact's Google Tag Manager MCP is what the Claude plugin Google Tag Manager by Markifact uses to work with Google Tag Manager. According to the plugin's listing in the claude.com marketplace, the MCP reviews containers; creates and updates tags, triggers and variables; previews workspaces; and publishes versions. The listing says it does this for web containers and for server containers, and it adds a condition on all changes: "Every change waits for your approval."